**A downstream job has to fetch the output of finished message batches on Claude Platform on AWS. What's the results-download permission called?**

It is `GetBatchInference`, which doubles as the permission for batch metadata. That one IAM action authorizes both routes:

```text
GET /v1/messages/batches/{id}
GET /v1/messages/batches/{id}/results
```

Your job may already have it. The managed policies `AnthropicReadOnlyAccess`, `AnthropicInferenceAccess` and `AnthropicLimitedAccess` each contain a `Get*` wildcard that includes `GetBatchInference`. The same fact works as a warning: a principal given any of those three policies gets the action for downloading batch results, even if you only meant it to look at batch metadata.